Study Participation Data is the name Anthropic gives to the interview responses, associated account data, and study and participation metadata collected through Anthropic Interviewer, its research survey tool on Claude Free, Pro and Max. For sessions completed on or after March 23, 2026, Anthropic workers who have a need to know are able to access a participant's Study Participation Data.